# Decision guide: choosing an output for a Claude Code SessionStart hook

A `SessionStart` hook runs when a Claude Code session starts or resumes. It can act through JSON fields in `hookSpecificOutput` or through an environment file. Match your goal to the channel.

| Goal | Use |
| :- | :- |
| Give Claude background | `additionalContext` |
| Supply the first user message | `initialUserMessage` |
| Name the session | `sessionTitle` |
| Get events when files change | `watchPaths` |
| Use freshly installed skills | `reloadSkills` |
| Set variables for later shell commands | `CLAUDE_ENV_FILE` |

The five JSON fields come in addition to the output fields shared by all hooks.

**If you want FileChanged events,** list the files in `watchPaths`. It is an array, the paths must be absolute, and the watch lasts for this session.

**If the hook writes into `~/.claude/skills/` or `.claude/skills/`,** return `reloadSkills` as `true`. Discovery usually happens before SessionStart hooks end, so those files could be missed at the first prompt. The flag triggers a fresh scan of skill and command directories after the hooks complete.

**If commands need environment variables,** write `export` statements to the file whose path is in `CLAUDE_ENV_FILE`, appending so other hooks' entries survive:

```bash
if [ -n "$CLAUDE_ENV_FILE" ]; then
  echo 'export DEBUG_LOG=true' >> "$CLAUDE_ENV_FILE"
fi
```

Besides SessionStart, only Setup, CwdChanged, and FileChanged hooks get this variable. No hook that runs in PowerShell gets it, including those using `"shell": "powershell"` and the default on Windows without Git Bash.